A recruiter notices that his Claude Cowork web tasks still run in his own Chrome window, while a newly hired colleague's tasks open in a side panel inside Claude Desktop. Neither of them has changed any settings.

The difference comes from how Cowork picks its default browser. The recruiter already uses Claude in Chrome, the extension that lets Claude work in a person's own Chrome browser, so it stays his default for web tasks in Cowork. His colleague doesn't have the extension. For people without it, or new to browser use in Cowork, Claude uses the built-in browser in the Claude Desktop app once it's available to them. That browser is rolling out gradually.

Either of them can switch at any time in Claude Desktop under **Settings > Cowork**, using **Preferred browser**.